**Q: `WebFetch` and `WebFetch(domain:*)` are just two spellings of the same Claude Code rule, right?**

Not quite. A bare `WebFetch` rule is the tool name with no `domain:` part, as in `"deny": ["WebFetch"]`. It and `WebFetch(domain:*)` both cover every URL, yet Claude Code applies them differently.

One difference concerns the sandbox, which keeps lists of allowed and denied domains for sandboxed commands. Only the `domain:` form in your settings also adds its domain to the sandbox's allowed or denied domain list. The bare form leaves the hosts that sandboxed commands can reach unchanged. Also note that the `*` wildcard in a WebFetch rule needs Claude Code v2.1.172 or later to match fetches.